**Starting tools before Claude's reply has finished**

The Anthropic Python SDK tool runner normally waits until your loop body for a reply ends before executing that reply's tools. It can instead run each tool the moment its call is fully written. That mode carries a risk, because an executed call is irreversible: should the reply get cut short or your code replace the history, the result never reaches the model, such as `claude-sonnet-5-6`, which may ask for the call a second time. Anything unsafe to repeat should be held with `runner.defer_tool_call()`. The mode requires both `stream=True` and `run_tools_eagerly=True`.

```python
runner = client.beta.messages.tool_runner(
    model="claude-sonnet-5-6",
    max_tokens=1024,
    tools=[sum],
    messages=[{"role": "user", "content": "What is 9 + 10?"}],
    run_tools_eagerly=True,
    stream=True,
)
```